"How is Auto working for your organization?" is the question on the feedback box for Auto, the model router in unified Claude that is in beta for Enterprise plan organizations. Once Auto is on, an organization can use the box to tell Anthropic what's working and what isn't. To reach it, go to the Analytics tab for Auto model and scroll to the bottom of the page.